A code review bot shows a live activity feed built from the notes Claude writes between tool calls. After the team moved the bot to Claude Sonnet 5.6, blank rows began to appear in the feed where the more detailed notes should be.

On the Claude API those notes are called progress updates, and they arrive as `thinking` blocks. Claude Sonnet 5.6 hides the longer ones by default: an update that runs beyond a sentence or two comes back as an empty `thinking` block.

To fill the blank rows, the developer sets the thinking `display` value so that these updates are shown. Without that setting, the longer updates stay empty. The move brings a second change worth planning for: thinking is always on for Claude Sonnet 5.6, so starting at `low` effort limits added cost and latency.